Sorting through an inbox often means archiving some messages, snoozing or pinning others, and moving, labeling or marking the rest as done. Some messages get shared with the team, assigned or delegated. Claude can perform each of these steps, but only where write access has been enabled by the user. They make up the triage feature of Spark, a plugin in the Claude marketplace.